**Go adds `New`, Java adds parentheses: spelling the automated Claude tool loop**

Letting a Claude SDK call the API, run tools and return their results without a hand-written loop requires the exact method for the language in use, and the spellings differ in small ways. A Go program uses `client.Beta.Messages.NewToolRunner()`, while a C# program drops the `New` and writes `client.Beta.Messages.ToolRunner()`. Java chains method calls: `client.beta().messages().toolRunner()`. PHP uses arrows, as in `$client->beta->messages->toolRunner()`, and TypeScript uses dots, as in `client.beta.messages.toolRunner()`. All five paths pass through the beta namespace and lead to the same feature, the tool runner.